Writing his first agent definition from memory, an engineer at a greenhouse-automation firm wants the model to work lightly on a routine weekly scan. He types that setting flush left, alongside `name` and `description`, then wonders whether it belongs there.

The Field monitor quickstart for Claude Managed Agents, a weekly blog-scanning agent, shows the placement. In the YAML frontmatter at the top of its `agent.md`, `effort` is not a top-level key. It is nested under `model`, next to the model's `id`:

```yaml
name: Field monitor
description: Scans software blogs for a topic and writes a weekly what-changed brief.
model:
  id: claude-opus-5-6
  effort: low
```

Here `model` is an object with two fields: `id: claude-opus-5-6` selects the model, and `effort: low` sits beside it at the same indentation. To match the quickstart, he moves his line under `model` and indents it.